A training coordinator at an insurance broker wants to offer coaching to staff who barely use Claude and learn from those who use it heavily. The developer supporting her has been asking team leads for names, which is slow and patchy.

For a Claude Enterprise organization, the Claude Enterprise Analytics API provides user activity data, meaning daily metrics for each user. The metrics cover:

* **Chat:** conversations, messages, projects, files, and artifacts
* **Claude Code:** sessions, commits, pull requests, lines of code, and tool actions
* **Chat and Cowork unified**, which brings Cowork's features into claude.ai chat: chat activity and Cowork sessions
* **Other Claude products**

The developer calls the API under `https://api.anthropic.com/v1/organizations/analytics/` with an Analytics API key from the primary owner. User activity is engagement data, so it is available on all Enterprise plans, and account managers and programmers can appear in the same coaching report.